Interactive virtual events are the first of five Unity scenarios described in the video-sdk skill of the partner-built Zoom plugin for Claude, found in Anthropic's knowledge-work-plugins repository. In this scenario, a Zoom Video SDK session is based on a Unity scene and carries branded interaction elements. The scenario also includes participant controls available at runtime and custom overlays.